**Q: I'm new to administering Claude Tag. I've put our Vercel token into the connector. Is that the whole setup, or is there another piece I should add?**

There's one more piece: the Vercel plugin from Anthropic's plugin marketplace. The Vercel connector in Claude Tag gives Claude its own credential for Vercel's HTTP API, and the plugin is what you pair with it so that Claude knows how to call that API. Add the plugin on the **Skills and plugins** tab of the Claude Tag admin settings, at https://claude.ai/admin-settings/claude-tag?access=plugins. That is a different tab from **Claude's connectors**, where you added the Vercel connector and its access token.